A desktop engineer at a retail chain looks after both Macs and Windows PCs. Head office staff use Claude on a company plan, while the analytics group reaches it through a cloud provider. Before proposing security monitoring of the code that Claude runs on these machines, she needs to know which setups qualify.

The Claude Cowork EDR sensor beta, which Anthropic announced on November 2, 2026, lets admins run an endpoint detection and response (EDR) sensor inside the virtual machine where Cowork runs code. The beta covers local Cowork sessions in Claude Desktop on macOS and Windows. It applies on Team and Enterprise plans, and through Amazon Bedrock, Google Cloud, or Microsoft Foundry.

She checks three things for each group: that the Cowork session is local and in Claude Desktop, that the computer runs macOS or Windows, and that access comes through one of those plans or providers.